The Chrome integration for Claude Code lets Claude control your browser using your logged-in sessions. It is one of the integrations that let Claude work with services outside your codebase. Its uses are testing web apps, filling forms, and automating sites that don't offer an API.